**Q: Despite the `--send` flag, `/ip-legal:cease-desist` doesn't actually deliver the letter to the other side, right?**

Right. The skill, part of the ip-legal plugin in Anthropic's claude-for-legal repository, lists sending the letter first among the things it does not do: "Drafting only. The user sends, after approval." The flag selects send mode, which drafts a cease-and-desist letter calibrated to your enforcement posture:

```
/ip-legal:cease-desist --send
```

Before any final draft is written to disk, a gate runs that surfaces the approver and automatic escalations from your practice profile's approval matrix. Once the letter is approved, delivering it to the recipient is up to you.